**Reading, changing or deleting one telemetry destination in Go**

With a destination ID in hand, a program using Anthropic's Go SDK can read, change or delete that telemetry destination through /v1/organizations/telemetry_destinations/{destination_id}. Reading (GET) and deleting (DELETE) need no params struct. Changing uses POST and needs a body. A read or a change yields `*anthropic.TelemetryDestination`, while a deletion yields `*anthropic.DeletedTelemetryDestination`. The methods are `Get`, `Update` and `Delete` under `client.Organization.TelemetryDestinations`.

```go
client.Organization.TelemetryDestinations.Get(ctx context.Context, destinationID string) (*anthropic.TelemetryDestination, error)
client.Organization.TelemetryDestinations.Update(ctx context.Context, destinationID string, body anthropic.OrganizationTelemetryDestinationUpdateParams) (*anthropic.TelemetryDestination, error)
client.Organization.TelemetryDestinations.Delete(ctx context.Context, destinationID string) (*anthropic.DeletedTelemetryDestination, error)
```